`creating-financial-models`, a custom skill for Claude in Anthropic's claude-cookbooks repository, lists five risk management practices as part of the best practices that it applies to financial models:

- identify and quantify key risks
- use probability-weighted scenarios
- stress test extreme cases
- consider correlation effects
- provide confidence intervals